**Giving early customers credentials of their own**

A language-tutoring app charges its first school customers through one back-end identity. The team now wants each school to have its own tokens, including one that can renew access.

The app uses Linked billing, a beta Claude Platform feature that lets customers pay for Claude usage through their own Claude organization. These schools approved only the deprecated scope `org:billing_attribution`, which gives them no token, so they're billed as the app's operator service account. An admin with the Admin role moves them over in three steps:

1. On the app's **Permissions** tab in the Claude Console, turn on `billing:attribution` under **Billing** and turn on **Offline access**.
2. Make sure that the app has a default workspace, where requests with a customer's own access token run.
3. Have each school approve again, asking for `billing:attribution offline_access`.

The new request leaves out `org:billing_attribution`, because combining it with those scopes gets `invalid_scope`.